**Anatomy of a computer tool use block in the Claude Messages API**

The Claude Messages API describes the actions of its `computer` toolset, such as double-clicking or pressing a key, with tool use blocks. `ComputerDoubleClickToolUseBlock`, `ComputerHoldKeyToolUseBlock`, `ComputerKeyToolUseBlock` and `ComputerLeftClickDragToolUseBlock` are separate types, but all of them carry the same six fields:

| Field | Content |
|---|---|
| `type` | `"tool_use"`, which is also the default |
| `id` | a string matching `^[a-zA-Z0-9_-]+$` |
| `caller` | a `ToolUseCaller` |
| `input` | an object specific to the action |
| `name` | the name of the action |
| `toolset_name` | `"computer"` |

The `id` pattern permits letters, digits, underscores and hyphens. The `caller` field records which party invoked the tool call. There are two possibilities: the model called the tool directly, or a server tool called it on the model's behalf.

`ComputerDoubleClickToolUseBlock` shows how one action fills in this frame. Its `name` is `"double_click"`, its `toolset_name` is `"computer"`, and its `input` is a `ComputerDoubleClickInput`. That input double-clicks the left mouse button at a given (x, y) pixel coordinate. When `coordinate` is omitted, the double-click happens at the current cursor position.

Tool use blocks are distinct from the config objects that the API also defines for computer actions. A config object holds the config overrides for a single action: `ComputerHoldKeyConfig` belongs to `hold_key`, `ComputerKeyConfig` to `key`, `ComputerLeftClickConfig` to `left_click`, and `ComputerLeftClickDragConfig` to `left_click_drag`.